**Briefing: what Deepgram provides and how developers access it**

*Subject.* This briefing covers Deepgram as presented in its README inside Anthropic's Claude Cookbooks repository, anthropics/claude-cookbooks.

*What does the company do?* The README describes Deepgram as a foundational AI company. It attributes four capabilities to it. Two concern audio: speech-to-text, meaning transcription of spoken words, and text-to-speech, meaning the generation of speech from writing. The other two are text-to-text and language intelligence. The stated aim is to make a developer's data readable and actionable, whether the consumer is a person or a machine.

*How does a developer get access?* Access begins at the Deepgram Console, console.deepgram.com. By the README's account, signing up there gives a free API key along with free credits, and a developer can then start building with what the README calls Deepgram's "powerful speech, text and intelligence" APIs.

*Which languages have SDKs?* Four software development kits appear in the README's list of resources. They cover Python (`deepgram-python-sdk`), Node (`deepgram-node-sdk`), .NET (`deepgram-dotnet-sdk`) and Go (`deepgram-go-sdk`). Every one of these repositories belongs to the deepgram organization on GitHub, so the Go kit, for example, is found at github.com/deepgram/deepgram-go-sdk.

*Whose claims are these?* The description of the company and the offer of a free key and credits come from the Deepgram README in the cookbook.